**An error after combining results from two code paths**

Picture an application where one function builds pre-fetched search results with citations turned on, while a custom tool's handler builds its results with citations turned off. When both sets end up in the same Claude API request, the request errors. The cause is the all-or-nothing rule for `search_result` blocks, the citable content blocks with a source and title: their citation settings cannot differ within a request. Both code paths should emit the same value, either `"citations": {"enabled": true}` everywhere or citations disabled everywhere. Disabled is the default.